A combined daily limit of 30,000 requests covers Heavy and Resource-Intensive calls together at one tier of the main Zoom REST API. Alongside that daily total sit short-window caps by endpoint category: 10/min for Resource-Intensive, 10/sec for Heavy, 20/sec for Medium and 30/sec for Light. These are the numbers for Pro accounts as listed in the rate-limits reference that ships with the Zoom Plugin, a Claude plugin for Zoom integrations.